Three narrower views can be made from a Claude Enterprise cost report that's grouped by both claude.ai project and the project tag `cost_code`, using beta groupings of the Usage and Cost Analytics API that require access to project tags. A total per cost code comes from keeping only the `tags.claude_project[cost_code]` group-by value. A total per project comes from keeping only `claude_project_id`. When you want just the rows for one project, or for one code such as `CC-4410`, add a project or project tag filter to the request.